**Comparison: `investigation-open` and `internal-investigation` in the `employment-legal` plugin**

Two skills in the Employment Counsel plugin (`employment-legal`), part of Anthropic's anthropics/claude-for-legal repository on GitHub, share the job of starting an internal investigation. One is the entry point that an attorney calls, and the other is a reference skill that stores the detailed material.

| | `investigation-open` | `internal-investigation` |
|---|---|---|
| Role | Skill invoked by command | Reference skill loaded by `investigation-open` |
| How it is reached | `/employment-legal:investigation-open` | Loaded in step 2 of the `investigation-open` instructions |
| What it holds | Short instructions and two examples | Detailed intake, privilege-formation requirements, sources checklist and log templates |

An attorney turns to `investigation-open` once a complaint or allegation has arrived and a privileged investigation workspace has to be set up. The command can be followed by a short account of what is alleged, as its argument hint "[brief description of the allegation]" suggests. With nothing after the command, the skill asks for the details instead.

The order of loading is fixed by the `investigation-open` instructions. Claude is told to read the plugin's configuration file first:

```
~/.claude/plugins/config/claude-for-legal/employment-legal/CLAUDE.md
```

After that, Claude loads `internal-investigation` and runs Mode 1 (Open). Because the intake detail, privilege-formation requirements, checklist and templates all live in the reference skill, `investigation-open` states that it must be loaded before any substantive work is done.